Literature comes first from a permitted literature connector; failing that, from PubMed and journal pages reached by `web_search` or `web_fetch` where those are allowed; failing that, from the attached documents. Registry data follows a parallel order: a permitted registry connector, whatever its tools are called, then API v2 through an allowed `web_fetch`, then the run's records from its files or built from web search. These are the fallbacks that the Clinical Trial Forecast skill (anthropics/life-sciences) gives for the prompt names "pubmed connector" or "pubmed MCP" and "clinical_trials connector" or "clinical_trials MCP".